**Three Title VII Theories Compared**

The claim-chart skill in the litigation-legal plugin of Anthropic's claude-for-legal repository provides three Title VII employment templates. Each is a baseline list of elements to be confirmed against the jurisdiction's pattern jury instruction or governing statute.

| Theory | Baseline authority | Elements |
|---|---|---|
| Disparate treatment | *McDonnell Douglas Corp. v. Green*, 411 U.S. 792 (1973) | Four, prima facie |
| Hostile work environment | *Harris v. Forklift Systems, Inc.*, 510 U.S. 17 (1993) | Five |
| Retaliation | *Burlington N. & S. F. R. Co. v. White*, 548 U.S. 53 (2006); *University of Texas Southwestern Med. Ctr. v. Nassar*, 570 U.S. 338 (2013) | Three, prima facie |

Disparate treatment requires protected-class membership, qualification for the position, an adverse employment action, and circumstances supporting an inference of discrimination. Those circumstances are often better treatment of similarly situated employees outside the class, or an outsider filling the position. The burden then shifts to the defendant to articulate a legitimate nondiscriminatory reason and returns to the plaintiff to show pretext. The chart should keep prima facie evidence apart from pretext evidence.

Hostile work environment also starts with protected-class membership. It adds unwelcome harassment, a basis in a protected characteristic, severity or pervasiveness sufficient to alter employment conditions and create an abusive environment, and employer liability. That last element depends on the harasser: a supervisor falls under *Faragher/Ellerth*, a coworker under *Vance v. Ball State University*, 570 U.S. 421 (2013).

Retaliation begins instead with protected activity, which means opposing discrimination or participating in a proceeding. Its other elements are a materially adverse action, one that would dissuade a reasonable employee from protected activity, and a but-for causal connection between the activity and the action.